**Can `cache_control` go inside a single member's config?**

*I tried to reason about caching per action, like putting `cache_control` under `screenshot` in `configs`. Is that how it works for computer use?*

That placement isn't supported. For the `computer_toolset_20260801` toolset in the Claude API, `cache_control` belongs on the toolset entry only, where it sets a prompt caching breakpoint at the toolset definition:

```json
{
  "type": "computer_toolset_20260801",
  "cache_control": { "type": "ephemeral" }
}
```

Breakpoints in the conversation follow a separate rule. Computer use calls often arrive several to a turn, which is called a batch action. When you mark any `tool_use` or `tool_result` block that belongs to such a batch, the breakpoint takes effect where the batch ends, whichever block in the batch carries it.